**One minute to save logs from a compromised tunnel**

One minute is the most an engineer should spend saving logs when responding to a compromised MCP tunnel in Claude Enterprise. The output may contain sensitive data and belongs on a safe system. If copying it there would hold up the shutdown of the tunnel stack, the copy happens after the stack is stopped. With several installs or projects, each is written to its own differently named file, and the first goes to `~/tunnel-logs.txt`.